**Three roles at OpusClip and how Claude Code changed them**

The tools used by OpusClip's go-to-market (GTM) team were not handed down from engineering; the team built them with Claude Code. Anthropic's case study follows three of its members.

**Franz-Josef Schrepf, Head of Enterprise Revenue and Partnerships.** Schrepf describes himself plainly: "I'm a revenue leader, not an engineer. I've never written production code. But after a few weeks with Claude Code, I was building workflows that my team uses daily."

**Blake Umlauf, GTM Engineer.** Umlauf moved into this role from a BDR (business development representative) position. In his view Claude Code made more sense for OpusClip than buying more software, since it lets a small team move quickly and build lightweight tools matched to how the team works. What made it effective for building, he said, was its handling of existing code: "It actually read my existing scripts before writing new ones. It behaved like a teammate who'd read the repo, not a stranger pasting snippets."

**Patrick Donnelly, Revenue Operations manager.** Donnelly automated manual renewal prep. His focus has since shifted to customer health scoring and pipeline automation.

**New hires.** People joining the team inherit this work through a shared GitHub repo of Claude Code skills, which are packaged instructions for running a task. The repo doubles as onboarding. A newcomer clones it on day one and at once has access to `/renewal-analysis`, `/morning-brief`, `/call-coaching` and every other workflow the team has built.